An equipment maintenance tool holds checklists in which one item often runs to three sentences: the action, the part and a warning. The developer wants a reference to cover the whole item. His workaround was to strip the periods so that automatic splitting would leave items intact.

That trick is unnecessary with custom content documents in the citations feature of the Claude Messages API. Citations point at chunks, the smallest units Claude can cite. A plain text document is chunked into sentences, but when a `document` block's `source` has `"type": "content"`, the API performs no further chunking. Every text block in the `content` list is exactly one chunk.

He places each checklist item in its own block, punctuation intact, and enables citations. The boundaries he draws are the boundaries Claude cites, so finer references would require him to supply smaller blocks.